Mei has her first request to Claude working through Google Vertex AI in TypeScript. Now she wants to do more than send one greeting, and the few examples that came with her package have run out. She starts to wonder whether she must work out the rest by trial and error.

There is a better place to look. Her package, `@anthropic-ai/vertex-sdk` (the Anthropic SDK for Google Vertex), extends the main Anthropic TypeScript SDK, which is published as `@anthropic-ai/sdk`. Because the Vertex library is built on the main one, further detail on how to use it is found in the main SDK's README.

That README is in the GitHub repository `anthropics/anthropic-sdk-typescript`. Mei keeps creating her client with `new AnthropicVertex()` and reads the main SDK's README for more on using the SDK.